**Reference card: fix a Claude prompt by deleting, by adding, or by both**

Some prompt problems call for new text and others call for cutting old text. Markdown here means markup such as headings, bold and lists, and a progress update is a note to the user during tool work.

**Delete**

*Replies carry too much Markdown.* Look at how the prompt is written. Its formatting might influence Claude's, and removing its Markdown can reduce Markdown in the output.

**Add**

*Claude Fable 5.2 starts working unannounced or says little along the way.* It might make the first tool call without stating its intent, and it sometimes writes few updates in long runs of tool calls. Ask for an opening line and for regular updates.

*An LLM-powered app needs a specific model string.* State a default that users can override, and give the exact ID:

```text
When an LLM is needed, please default to Claude Opus 5.6 unless the user requests
otherwise. The exact model string for Claude Opus 5.6 is claude-opus-5-6.
```

*You need more control over formatting.* Write detailed guidance. It can reserve Markdown primarily for `inline code`, code blocks and simple ## and ### headings, and steer away from bold and italics. It can permit lists only for truly discrete items best shown that way, or when the user explicitly asks for a list or ranking. Depending on the model, such strictness can suppress structure that the content needs.

**Delete, then add**

*Claude Fable 5.1 leaves users uninformed in long tool-calling turns.* It tends to write few progress updates. Cut any instruction that holds them back, then request them explicitly.